**First streamed event has `"content": []`. Did the model return nothing?**

*Brand new to streaming with the Claude Messages API. I parse the first event, find an empty content list, and my code reports a blank reply.*

Nothing went wrong; you stopped reading at the opening event. `message_start` always comes first and describes the message before any content has streamed:

```sse
event: message_start
data: {"type": "message_start", "message": {"id": "msg_01...", "type": "message", "role": "assistant", "content": [], "model": "claude-opus-5-6", "stop_reason": null, "stop_sequence": null}}
```

The `id`, `type`, `role` and `model` fields are usable right away. The `content` array is empty, and `stop_reason` and `stop_sequence` are both `null`. Content follows in `content_block_start`, `content_block_delta` and `content_block_stop` events, and the stop reason arrives later in `message_delta`. Keep reading until `message_stop`.